**Q: In my web app, Zoom's meeting toolbar gets cut off at the edge of the window. We use the Meeting SDK's Client View. How do I pull it back on screen?**

The troubleshooting guide in the partner-built Zoom plugin for Claude attributes a cropped or off-screen toolbar to the Zoom UI exceeding the viewport. Its Client View fix pins the root container, `#zmmtg-root`, to the full viewport and scales it to 0.95, with the transform origin at the top center:

```css
#zmmtg-root {
  position: fixed !important;
  top: 0 !important;
  left: 0 !important;
  right: 0 !important;
  bottom: 0 !important;
  width: 100vw !important;
  height: 100vh !important;
  transform: scale(0.95) !important;
  transform-origin: top center !important;
}
```

Every declaration in the rule is marked `!important`.